Sessions of a music-metadata tagging agent never get a working sandbox on a cluster that uses both IPv4 and IPv6. The developer has reread the network policies twice and finds nothing wrong with them.

The place to look is the log of the sandbox's `worker` container. In self-hosted Claude Managed Agents on Kubernetes, a sandbox checks at startup that blocked addresses really are unreachable. When a check fails, the container logs this text, followed by an address:

```
refusing to start: this pod can still reach
```

Two common causes fit her case. The network plugin may not be enforcing policies for that address's IP version, and it must, IPv6 included. Alternatively, one of her own network policies or host firewall rules may open the address, which she fixes by excluding sandboxes from that rule. A third common cause is that the address is a DNS server on the node.